**Who hardens the image and isolates sessions?**

Someone has to lock down the image an agent runs in, decide what outbound traffic may leave it, protect and rotate the key used by the worker, and stop one session from touching another. In Claude Managed Agents, which is in beta, that work falls to you once you pick a self-hosted sandbox, because you then operate the hosts of the worker (the program that executes the agent's bash and file tool calls). That key is called the environment key on the Claude API. A cloud environment, by contrast, leaves you nothing to operate.